**Why `api://{client-id}` alone doesn't work for a Claude connector**

An Entra app registration that lists nothing but its default `api://{client-id}` URI can't serve an MCP server used as a Claude connector. The reason is what Claude asks for: a token whose OAuth `resource` is the whole MCP server URL, such as `https://your-server.example.com/mcp` with its path. For Microsoft Entra ID to issue that token, the URL has to be present on the protected API's app registration as an Application ID URI. The setting is found under **Expose an API > Application ID URI** and is called `identifierUris` in the manifest.